A retiring consultant plans to delete his Claude account this weekend. He has already run a data export and sees every client-workshop worksheet listed there as an artifact with a link, so he believes his work is safe.

Those links will not serve him later. Once a Claude account is deleted or closed, the artifact links in an export can't be opened. Nor is there a fallback in the export that is emailed when a personal account closes, since that one doesn't include artifacts.

The order of steps matters. While his account is still active, he should open each artifact he wants to keep and export or download it, where that option is available. Only after those copies are saved should he delete or close the account.